# Worked example: a hook that stopped running after a capacity change

A platform team operates a Claude Code self-hosted environment (public beta on Team and Enterprise plans). Its cloud sessions list two repositories, `api` first and `web` second, and are not threads in a project. A hook is defined in `api/.claude/settings.json`.

**Before.** The runner used the default `--capacity 1` with the built-in checkout. Sessions started in `api`, the first repository listed, so its settings file acted as project settings, its hook ran, and its `.mcp.json` loaded. A deny rule and an `env` block in `web/.claude/settings.json` never applied, because Claude Code takes project settings from the starting directory and at most one repository's file counts.

**The change.** The team restarted the runner with `--capacity 4`.

**After.** With a capacity above one, each session starts in a per-session directory that contains both checkouts. Adding a `checkout` hook would have had the same effect. Neither repository's settings file acts as project settings now, so the `api` hook no longer runs, and neither `.mcp.json` loads.

**The fix.**

1. Move the hook and the deny rule into `~/.claude/settings.json` on the runner host. The runner seeds that file into every session, whatever the starting directory.
2. Rewrite `Read` and `Edit` rule paths as `//` absolute or `~/` home-relative patterns, since other forms anchor at the settings source or the current directory.
3. Revisit hook commands that use `$CLAUDE_PROJECT_DIR`. It now points to the per-session directory, not to the `api` checkout.
4. If the hook script is delivered through a Kubernetes ConfigMap or Secret mounted under `~/.claude/hooks/` (Linux, Claude Code v2.1.339 or later), set `defaultMode: 0755` on the volume.
5. Restart the runner so that it captures the new host config.